**Checking the status and content of a web fetch (TypeScript Agent SDK)**

After Claude fetches a URL, an application on the TypeScript Agent SDK can inspect both what came back and how the request went. The string `result` holds the content, while `code`, `codeText`, `bytes`, `durationMs` and `url` supply the HTTP status and metadata. An `artifactRead` object appears only on some fetches. These fields make up `WebFetchOutput`, which the `WebFetch` tool returns.

```typescript
function summarizeFetch(output: { url: string; code: number; codeText: string; bytes: number }) {
  return `${output.url}: ${output.code} ${output.codeText}, ${output.bytes} bytes`;
}
```